The Dependencies field of an organization's internal Agent Skills registry lists what a Skill requires from outside itself: MCP servers, packages or external services. The Evaluation status field records two items, the date of the Skill's last evaluation and the results of it. They are two of the five fields to keep per Skill, next to Purpose, Owner and Version.